SEP-1024, created on 2025-07-22, lists silent command execution and lack of visibility among the attack vectors of one-click installation of local Model Context Protocol (MCP) servers. Silent command execution means that an MCP client can automatically run embedded commands without the user reviewing or consenting to them. Lack of visibility means that users have no insight into which commands run on their systems, which creates opportunities for data exfiltration, system compromise and privilege escalation.